Each Monday, Devon raises the number of Claude Code worker pods by hand, and each Friday he lowers it. He wants Kubernetes to make that decision for him.

Claude Code self-hosted environments, in public beta on Team and Enterprise plans, expose Prometheus series for two scaling styles. Runners execute sessions, and the orchestrator starts runners as sessions queue.

For queue-depth scaling, he feeds `claude_code_self_hosted_orchestrator_pool_pending_sessions`, the total of sessions waiting on a runner for the environment, into the HPA or KEDA scaler. `queue_pending_sessions` is the wrong input for this. For capacity scaling, he uses the ratio of the runner's `claude_code_self_hosted_runner_active_sessions` to `claude_code_self_hosted_runner_capacity`.

The query also needs a gate before it reaches the scaler, applied per instance so that a disconnected replica's stale value is left out:

```
claude_code_self_hosted_orchestrator_connected == 1
```